A developer at a car rental company writes one Python helper for three jobs: adding Claude to a branch's Slack channel, changing a channel and changing a workspace. The helper drops the configuration block whenever it is empty, and he needs to know when that is allowed.

In the Claude Tag API (beta, Claude Enterprise organizations only), it depends on the operation:

| Operation | `settings` object |
| --- | --- |
| Set Up Slack Channel | Accepted, optional |
| Update Slack Channel | Required |
| Update Slack Workspace | Required |

A setup can go without it, whereas both updates must carry it. Inside the object each of the six settings is optional, so an update may name just one:

```json
{"settings": {"instructions": "Answer with branch opening hours in local time."}}
```